**Does `max_tokens` include thinking on the Claude API?**

*I thought `max_tokens` just limited the final answer, but since enabling thinking my replies get truncated. Also, does it cap my whole tool loop?*

`max_tokens` is a hard ceiling on thinking and text combined, so Claude's reasoning draws from the same allowance as the reply. When the value is set too low, the answer is cut off, which matches what you're seeing. Raise it enough to leave room for both parts. As for the tool loop, the limit applies to one request at a time, and every request in the loop carries its own `max_tokens`. It therefore bounds each individual call and doesn't act as a single total for the loop.